A paralegal has set up custom styles and personal preferences in Claude so that replies come back short and formal. Whenever he starts a temporary conversation with the ghost icon, he retypes those instructions, assuming that Claude knows nothing about him there.

The retyping is unnecessary. The ghost icon opens an incognito chat, and Claude can access profile information, such as custom styles and personal preferences, within it.

Profile information is distinct from Claude's memory. For people who use memory, starting an incognito chat doesn't use the existing memory, and the chat isn't included in future memory entries. The paralegal's profile information stays accessible to Claude, while the conversation itself is left out of his chat history.